**Q: Cheaper and faster are basically the same tuning job, right? So one command in the claude-api skill should handle both for my Claude app?**

The skill treats them as two workflows. `/claude-api cost-optimize` is for cutting spend, and `/claude-api latency-optimize` is for cutting response time. Pick by the problem you have: a bill that is too high points to the first, and users waiting too long for replies points to the second.

What they share is the condition that quality holds while the number drops. An eval, meaning a set of inputs run through your app and graded, is how you measure that. If you built yours with `/claude-api build-eval` for either purpose, its handover points you to the matching command.